Carrier, service, price and delivery date are the four details attached to each available shipping option when a user asks Claude how a Print.com print product could be delivered. With them, a franchise business ordering flyers, for example, can see when the run could arrive and what each delivery choice costs. These shipping estimates come from the Print.com connector for Claude, made by Print.com BV.